Reasoning lost by routing leaves a product built on the Claude API with two options. The term describes turns where an older model cannot read the `thinking` blocks that a newer model produced. If the product needs that reasoning on every turn, keep the conversation on the model that produced it and change models only at conversation boundaries. If the product needs the older model on certain turns, accept that those turns run without the newer model's reasoning.